**I've been setting `inferenceGatewayAutoModeServerChecks` to false so that Code sessions don't send session details to our model provider. Is that still the right switch?**

It isn't the one to rely on. In Claude Desktop on third-party (3P) with an LLM gateway, `inferenceGatewayAutoModeServerChecks` is deprecated in favor of the **Allow Auto mode** setting. To keep session details, such as rules, folder paths and a user name, from your provider in Code, turn **Allow Auto mode** off.

The older key's off value is narrowing. It will cover only shell commands outside Auto mode, because apps ignore off for other risky actions once Anthropic ends the built-in check that reviews them. Leaving it off also means that Manual shell commands in the Claude tab get no check.